**I forgot `status` on my "job started" message. Does it matter?**

*The content clearly says the tests are still going, so the call should stay open, right?*

The `status` field decides that, whatever the text says. With async tools on the Claude Messages API (Claude Opus 4.8 and newer), a running result is a `tool_result` block with `status: "running"`, and it leaves the call open. Every other `tool_result` block is a final result and ends the call, including one with no `status` field. Your message therefore ended the call. This version keeps it open:

```json
{ "type": "tool_result", "tool_use_id": "toolu_01", "content": "Started job 12. The tests are still running.", "status": "running" }
```

When the job finishes, send a block with the same `tool_use_id`, the outcome as `content`, and no `status`.